An active Grid connection extends what an organization owns in the Claude Tag API (beta, Claude Enterprise organizations only). The Grid is a Slack Enterprise Grid, a group of several workspaces under one company. While the connection lasts, your organization also owns each workspace in that Grid that no other organization has connected. After such a workspace is set up, meaning Claude Tag holds a settings record for it, the API handles it like any other workspace. The Grid itself isn't a resource of the API and has no ID in it.